Losing both a previous role and every governed feature, immediately, is what happens to Claude Enterprise members who are switched over too early during role-based permissions setup. The safe order is to create custom roles, set admin and connector permissions where they are used, create groups, and confirm that everyone has a group. Only after those four things are done should members' roles be changed to "Custom."